**Reading the output of a background compaction swap (Python SDK)**

An application on the Claude API that uses background compaction (beta `compact-2026-09-04`) requests a summary while the conversation continues, then applies the result with a small function. `history` is the message list, `summary` is the compaction response, and `sent` is how many messages the compaction request contained.

```python
def swap_in(history, summary, sent):
    if summary.stop_reason == "compaction":
        history[:sent] = [{"role": "assistant", "content": summary.content}]
        print(f"Swapped {sent} messages")
```

Two outcomes can show up on the console.

**The console prints `Swapped 5 messages`.** The response had `stop_reason` `"compaction"`, so a summary exists. The request had carried messages 1 to 5. Suppose messages 6, 7 and 8 were appended while it ran. The slice assignment removed the first five entries and inserted one `assistant` message whose content is the compaction block. Eight entries became four:

```
before: 1, 2, 3, 4, 5, 6, 7, 8
after:  block, 6, 7, 8
```

A reader used to the regular compaction loop might expect only the block to remain, because that loop overwrites the entire history with the returned message. The background version touches only the messages that were sent, which is why the three newer ones survive behind the block.

**The console prints nothing.** The response completed with some other `stop_reason`. Claude produced no summary, the `if` body was skipped, and all eight messages are still in the list. This outcome counts as a failed compaction request. The application keeps using the full history, and because nothing is pending any more, it can start a new compaction request.